**Q: I found a Claude Code mod that looks handy, but I'm nervous about running a stranger's code. Is there a way to see what it does without loading it?**

Yes. A mod is a plugin whose event handlers run inside Claude Code with your permissions, and you can list its behavior before installing it. First get the plugin's files, for example by cloning its repository. Then run `claude plugin validate` in your shell on the plugin's directory:

```bash
claude plugin validate ./some-mod
```

Two lines in the output are the ones to read. The `hooks:` line lists the events the mod handles. The `calls:` line lists what it asks Claude Code to do, such as read a file or make a network request. You get this list without running the mod.